**Our Google Cloud invoice for Claude Opus 5.6 fast mode may not match Anthropic's price list, according to finance. Why would that happen?**

Check which of the two offerings you're on, because the names differ only in the parenthesis. On Claude Models on Google Cloud (Google managed), a partner-operated platform, Google Cloud sets the fast mode prices, and that includes Claude Opus 5.6. Look those up in Google Cloud's price list. On Claude Models on Google Cloud (Anthropic managed), Anthropic's own fast mode prices for Claude Opus 5.6 apply: $8 per million input tokens and $40 per million output tokens. Fast mode is the premium-priced option that provides up to 2.5x higher output tokens per second.